Tokenization is the first stage Claude performs on a request received through Google Cloud's Vertex AI. In this stage, Claude divides the input text into smaller chunks known as tokens. A token can be a whole word, part of a word, a space, or a symbol. Treating each word as one token is a convenient simplification for learning, although real tokens do not always match words.